**Q: Did DoorDash actually ship anything faster with AI? How do the lessons spread from the teams that did?**

DoorDash co-founder Andy Fang says it did. Speaking with Claude Code creator Boris Cherny in an "Office Hours with Boris Cherny" conversation, Fang said that DoorDash used AI to shave the timelines of some massive product launches by more than half, pulling the launch dates in significantly. To spread the gains, the company looks for pockets where this kind of success is happening, asks the people involved what they did that worked so well, and has them publish written artifacts explaining it so that others can see what is going on.